# Troubleshooting: an agent misbehaves on Claude Sonnet 5.6 although requests succeed

These symptoms can appear in Claude Messages API agents after a move to Claude Sonnet 5.6, often with no error response.

**The agent repeats tool calls or states values that look invented.** Check whether you use context editing with `clear_tool_uses_20250919`, which clears old tool results. Claude 5.5 and earlier models get a warning before the clearing, and Claude Sonnet 5.6 gets none, so it might fetch the results again. Claude Sonnet 5.5 and Claude Sonnet 5.6 are both capable of making up cleared values. Verify that the agent retains the results it depends on.

**The model calls a tool that you no longer send.** Leaving a tool out of the request partway through a conversation counts as an edit. Claude Sonnet 5.6 might go on calling that tool even when the request returns no error. Use a `tool_removal` block, which is in beta, to remove it.

**Tool arguments fail to parse or match.** If you came from Claude Sonnet 4.5, Claude Sonnet 4 or Claude Haiku 4.5, Claude Sonnet 5.6 may escape arguments differently, and a standard JSON parser is the fix. After a move from Claude Sonnet 4, also expect trailing newlines to remain in string values, which affects exact-match code.

**Points or bounding boxes land in the wrong place.** Rescaling code may still assume limits of 1,568 pixels and 1,568 visual tokens. Claude Sonnet 5.6 uses 2,576 pixels on the long edge and 4,784 visual tokens, and the lower numbers can produce wrong coordinates silently.

**The interface looks frozen, or the client times out.** Claude Sonnet 5.6 delivers each thinking summary only once its reasoning has ended. Show progress by other means, or switch to thinking titles (beta). With LiteLLM or any client that waits for text, guard against timeouts during thinking.